One step in Rafael's localization script keeps ending in an error about output that didn't match the expected JSON shape. He considers wrapping the step in a retry loop of his own.

Claude Code dynamic workflows already retry. In a workflow script, which orchestrates subagents, an `agent()` call given a `schema` option expects its subagent to return JSON matching that shape. The subagent gets five attempts. If its output still fails validation after the fifth, the call fails, and the error includes the last validation failure.

Rafael has two things to work with. The error text shows what was wrong on the final try, which he can compare with his prompt and schema. If five attempts is the wrong number for this job, he sets `MAX_STRUCTURED_OUTPUT_RETRIES` to change the count. A schema that Claude Code proves self-contradictory is a separate case: that call fails before the subagent ever starts.